**Holding extra text for the next user message on the Claude API**

Text typed by a user during a tool loop normally rides along with the tool results, as a text block after the last one. Sometimes an application has to hold it back and send it with the following user message. Check the assistant turn being answered: did it use programmatic tool calling, or call a server tool whose result hasn't arrived? If either is true, the reply message is restricted to `tool_result` blocks, with no text block beside them.